**Q: A customer says they cut off our app yesterday, yet our dashboard still marks them as connected. Did we miss a message from Anthropic?**

You missed nothing, because Anthropic doesn't tell you when a customer unlinks. Under Linked billing, part of the Claude Platform OAuth beta, a customer can unlink your app at any time from their Linked platforms page at platform.claude.com/keys/linked-platforms.

Your dashboard stays stale until your product checks link status itself. You decide when that happens: after a request is refused, before you bill the customer, or on a schedule that covers every customer. New requests that bill the customer typically stop within about 10 seconds of an unlink, whoever did it, so a refused request may be your first sign.